**From template to amended protocol: a timeline**

The stages below follow a clinical trial protocol written with the template from clinical-trial-protocol, a Claude Code skill in the healthcare plugin of Anthropic's GitHub repository anthropics/healthcare.

**Start.** The template is one of the skill's assets, found at `plugins/healthcare/skills/clinical-trial-protocol/assets/FDA-Clinical-Protocol-Template.md`. Its section headers come with formatting that generates a table of contents.

**Drafting.** The template supplies example text as an aid to writing. For each passage of it, the writer keeps the wording as it stands, adapts it, or deletes it when it is not appropriate to the protocol. Adapting means fitting it to the design and conduct of the planned trial and to the study intervention, the template's term for the drug, biologic or device.

**Every revision.** The footer of each page holds a version number and a date, and both should be updated whenever the protocol is revised. The template treats this version control as important for tracking development, revisions and amendments, and as necessary so that everyone conducting the study works from the correct version.

**Before finalizing and distributing.** Two parts of the template come out at this point. The Preface is removed, and so is Resources, the list of links to regulations and guidance documents.

**After approval.** When an approved and "final" protocol is changed, the protocol amendment history should be maintained. The template directs the writer to its Section 10.4 for that history.